Direction of travel determines where tool-related content adds tokens on the Claude API. The output of a function that an application has run goes toward the model, so it adds tokens on the request side; that output is carried in a `tool_result` content block. Claude's call to the function adds tokens in the response where Claude makes it, and it adds tokens in any request that contains it. That call, counted on both sides, is the `tool_use` content block.